**Deciding where model-written scripts should run**

A two-person startup is building a research agent that connects to several Model Context Protocol (MCP) servers. They want the model to write small programs that chain tools together, and one founder asks, "Which runtime are we supposed to use?"

What they are building is MCP programmatic tool calling (code mode), in which the model writes code that calls tools and the code executes in an isolated environment called a sandbox. No single runtime is prescribed. Three questions decide the choice: which language the model should write, which language the host application is written in, and how much isolation is needed.

Deno, `isolated-vm`, Monty, pctx and Wasmtime are example runtimes for this pattern, and none of them is an endorsement. Monty is experimental and pctx is early-stage, so the founders should evaluate each candidate's maturity for their own use case before committing.